Does a key that overwrites a Claude Enterprise organization's IP allowlist need a second permission to view the current list first? It does not. In the beta IP allowlist endpoints of the Admin API, the replace permission includes reading, so `write:ip_allowlist` alone covers both steps on an Enterprise Admin API key. When the list should be visible but not changeable, `read:ip_allowlist` is the scope to select.